**When I update a Claude Tag Bundle credential, do I have to resend every field? And what if one of my fields is rejected?**

You don't have to resend everything. With Update Bundle Credential in the beta organization API, any field you leave out stays unchanged, and the credential keeps its identifier. The update is all or nothing: if any field is refused, no field is stored.

```
POST /v1/organizations/claude_tag/bundles/{bundle_id}/credentials/{credential_id}
```

One item can be mandatory. The secret must be included if the update lets the credential match requests that it did not match before, or if it changes a setting in `auth`.